**Which Activity Feed events cover a Claude Tag domain entry being added or edited?**

*Our admin edits domain entries on Claude Tag Bundles and I can't find any event with "domain" in its name. What should I filter on?*

Filter on the proxy rule events. In Claude Tag event names, a "proxy rule" is either a domain entry or the hosts and paths that get a Bundle credential. Adding an entry records `ccr_agent_proxy_rule_created`, and editing one records `ccr_agent_proxy_rule_updated`. Each describes the entry as it stands once the change is made.

These events appear whether the admin works in claude.ai or through the Claude Tag API, which is in beta and limited to Claude Enterprise organizations. The feed records them only while the Compliance API is on for your organization.